`custom_tool_use_id` links a `user.custom_tool_result` event to the `agent.custom_tool_use` event it answers in Claude Managed Agents; its value is that event's `id`. An orchestrator (the process reading the session's event stream) checks the type, the tool name and the permission, then runs the call with host credentials. In TypeScript:

```ts
for await (const event of stream) {
  if (event.type === 'agent.custom_tool_use' && event.name === 'linear_graphql' && event.evaluated_permission === 'allow') {
    const result = await linear.request(event.input.query, event.input.vars) // host's key
    await client.beta.sessions.events.send(session.id, {
      events: [{
        type: 'user.custom_tool_result',
        custom_tool_use_id: event.id,
        content: [{ type: 'text', text: JSON.stringify(result) }],
      }],
    })
  }
}
```

This branch covers `allow` only; `ask` and `deny` are handled differently.